Prompts, responses and tool results from a self-hosted Claude Code cloud session reach `api.anthropic.com` even when inference happens in your own cloud account, because the session's event stream carries the conversation there. What moves is the destination of model requests, which otherwise default to the Anthropic API. The option that redirects them is having the runner send model requests to Amazon Bedrock or Google Cloud's Agent Platform, within the self-hosted environments public beta (Team and Enterprise plans, off by default).